**Once I hand a task to Claude Cowork, is there any way to see what it intends to do, or do I just wait for the result?**

You don't have to wait. When Claude starts a task in Claude Cowork, it lays out what it's going to do in the progress tab. Skim that plan once it has been made, with three questions in mind:

- Does the plan make sense?
- Are the steps in the right order?
- Is it using the right sources?

If any answer is no, redirect Claude. Suppose you asked for a summary of this quarter's contracts and the plan lists last year's files as the source. That's your cue to step in and point Claude to the correct ones.